**Q: Do I have to ping Claude Tag every week to get the status digest?**

No. You send one message, one time, in the team's channel to set up a routine, which is work Claude repeats on a schedule. Every week after that, Claude posts the digest without a new request. It builds the digest from the channel's threads and from the tickets and pull requests linked in those threads. For this to work, Claude Tag needs to be in the channel and the team's tracker needs to be connected. In that first message, include the day, the time zone and the sections your team wants.